`initial_events` in a Claude Managed Agents scheduled deployment are replayed verbatim, according to the CLAUDE.md file of the anthropics/launch-your-agent repository. A scheduled deployment runs an agent on a cron schedule with a timezone. Because the events are replayed word for word, CLAUDE.md requires that the kickoff text, the text that starts the agent's work, use relative dates and never literal ones.